**The `<id>` in `~/.claude/plugins/data/<id>/`**

`<id>` is the last part of a Claude Code plugin's data directory path, the folder that `${CLAUDE_PLUGIN_DATA}` resolves to. It is the plugin identifier with one transformation: every character other than letters, digits, `_` and `-` is replaced by `-`. The identifier `my-plugin@my-marketplace` contains an `@`, so its `<id>` is `my-plugin-my-marketplace`.

```text
~/.claude/plugins/data/my-plugin-my-marketplace/
```